`claude_in_chrome_default_site_policy`, shown to admins as "Default for all sites", says whether sites are allowed or blocked by default when Claude uses a browser. The Compliance API reports it in `GET /v1/compliance/organizations/{organization_id}/settings`. With `allow`, Claude can use all sites except those in `claude_in_chrome_blocked_sites` ("Blocked sites"). With `block`, Claude can use only the sites in `claude_in_chrome_allowed_sites` ("Allowed sites"). The default policy can therefore block sites that the blocked list never names.

```json
{
  "type": "string",
  "name": "claude_in_chrome_default_site_policy",
  "value": "block"
}
```